A quantitative researcher kept waiting for machines because each simulation on past prices filled their memory. The job she was running is backtesting: replaying historical market data through a trading model to see how it would have performed. These runs are memory-hungry. Anthropic's case study on Optiver describes how that trading firm goes after the waste. Finding it used to start with an engineer's hunch. Now Optiver's engineers set the goal, and Claude uses the firm's internal profiling tools to measure, trace and fix the inefficiencies itself. In early results, Optiver's backtests used 30% less memory, which lets more of them run on the same machines. The 30% figure is reported as an early result.